A freelance ad producer has a selfie of the presenter and two shots of a sneaker. He wonders whether attaching the selfie twice would keep the face more consistent, and whether one product shot is enough.

The pre-generation checklist in the QuickDesign skill (anthropics/claude-plugins-community) sets the count. Subject identity gets one reference image. A product or prop gets as many angles as the user provided, typically 1 to 3. According to the skill, passing the avatar twice does not strengthen identity and only causes confusion, while each product angle carries information the others lack.

For an image edit with nano-banana-2, that means three references: `avatar.jpg` for identity, then the two product shots.

```bash
quickdesign image generate \
  --model nano-banana-2 \
  --reference-image /path/to/avatar.jpg \
  --reference-image /path/to/product-side.jpg \
  --reference-image /path/to/product-top.jpg \
  --aspect-ratio 9:16 \
  --resolution 2K \
  --prompt "@Image1 holds a sneaker matching @Image2 exactly (replicate the stitching pattern visible in @Image3)..." \
  -o ./edit.png --wait
```